**Okay, so I've got my Zoom Team Chat client object. How do I actually get my code to run when someone sends a chat message?**

You register a handler on the client's `webEventConsumer`. In Zoom Rivet, a `TeamChatClient` subscribes to webhook events by calling `webEventConsumer.event(name, handler)`, where the name identifies the event. The getting-started pattern in the Zoom plugin from Anthropic's knowledge-work-plugins repository listens for `chat_message.sent`, pulls `payload` out of the handler's argument, and writes it to the console:

```javascript
teamchatClient.webEventConsumer.event("chat_message.sent", ({ payload }) => {
  console.log("event", payload);
});
```

Here `teamchatClient` is the instance built with `new TeamChatClient({...})`. Logging is all the example's handler does.